**Reading every page of a Claude API cost report**

Cost rows from the Claude API's beta Get Cost By Dimension endpoint (`GET /v1/organizations/analytics/cost`) can span several pages. To collect all of them, repeat the original request with the same `starting_at`, filters and `group_by[]` values, and add one parameter, `page`. Its value is the opaque cursor from the last response, which arrives in the field `next_page`. Stop when `has_more` is false, because `next_page` is null at that point. A cursor can expire after a data refresh, in which case the request returns HTTP 410 and paging restarts from the first page.